Someone who runs learning programs at a professional services company wants a sense of how large a firm-wide AI training effort can get, beyond a single workshop. Anthropic's customer Q&A on PwC's use of Claude Code offers one figure: a 30,000-person training rollout was underway across PwC. The rollout was described as in progress, not completed. For scale, the same Q&A with PwC partner Ussama Baggili covers a single session in which 400 leaders and consultants were trained on Claude Code in about an hour, and Baggili puts PwC's headcount at 400,000 people. Baggili leads legacy and mainframe modernization at PwC, and the systemized Claude Code workflows he built there spread to a firm-wide training initiative.